**A plugin version built from a SHA-256 digest**

Some Claude Code plugins carry a version made of a SHA-256 digest cut down to 12 characters. The digest has two possible origins: a `sha256` pin written in the plugin's marketplace entry, or, when the entry has no pin, the file that was downloaded. Claude Code uses this rule for plugins whose marketplace entry has the `archive` source type, and only when both the manifest and the entry omit `version`.